**Q: What do I put in `aud` for a Linked billing client assertion? I can't find the value anywhere.**

The value appears after you save. In the Claude Console, go to your OAuth app's **Client authentication** tab, select the identity provider, set which tokens match, and click **Save**. The tab then shows a field called **Expected audience**.

Configure your identity provider so that the client assertions it issues, the short-lived JWTs your back end sends to `auth.claude.com`, carry that exact value in the `aud` claim. Copy it as displayed instead of guessing or adapting it. This step is part of setting up Linked billing, the Claude API beta that lets customers pay through their own Claude organization.